# Worked example: confirming a document edit in the MCP Inspector

The example server in the Claude Academy course "Building with the Claude API" is built with the Python MCP SDK and offers two tools: `read_doc_contents`, which reads a document, and `edit_document`, which edits one by replacing text. The goal here is to prove that an edit really changes the document, using only the MCP Inspector, the SDK's browser-based testing interface. The server is already connected.

**Finding the tools.** The developer opens the Tools tab. Version 2 of the inspector, which `mcp dev` now starts, lists both tools there without a "List Tools" button. Version 1 required a click on "List Tools" before they appeared.

**First read.** Selecting `read_doc_contents` opens its testing interface. The developer enters the document ID "deposition.md" and runs the tool with "Execute Tool" (labeled "Run Tool" in version 1). The inspector reports "Success" and shows the document's text, which begins "A report deposition covers". This output is the baseline for comparison.

**The edit.** Next the developer selects `edit_document`, fills in its required parameters so that one piece of text in "deposition.md" is replaced by another, and runs it. As with any tool, the inspector shows the result, including whatever content or success message came back.

**Second read.** The inspector allows operations to be chained, so the developer immediately runs `read_doc_contents` on "deposition.md" again. If the returned text contains the replacement, the change was applied correctly. If the original wording is still there, `edit_document` needs debugging.